Encryption is what to expect from any advisor model outside a list of five when using the beta advisor tool on the Claude Messages API, where the model handling your request (the executor) asks another model for guidance mid-generation. The five that answer in plaintext are Claude Sonnet 4.6, Claude Sonnet 5, Claude Opus 4.6, Claude Opus 4.7 and Claude Opus 4.8. Their guidance sits in a `text` field under the type `advisor_result`. Any other advisor, Claude Opus 5.6 for example, puts its guidance in `encrypted_content` under the type `advisor_redacted_result`.